**Which client features should a new MCP implementation avoid?**

A developer starting a new Model Context Protocol (MCP) implementation should not build on two client features that are scheduled for removal. Protocol version `2026-07-28` marked both as deprecated. The first is roots, whose job of conveying directories or files moves to tool parameters, resource URIs, or server configuration. The second is sampling, for which the protocol defines no replacement that runs through the client, so direct integration with LLM provider APIs is the recommended path.